`:streamRawPredict` is the separate endpoint that Claude Models on Google Cloud (Google managed) provides for streaming; the URL ends in that suffix instead of `:rawPredict`. Claude Models on Google Cloud (Anthropic managed) handles the same need inside the request body, where this setting turns streaming on:

```json
"stream": true
```